**Q: Any official Zoom sample code for the Meeting SDK? I'd rather clone something than start blank.**

Zoom publishes several under github.com/zoom, and the Zoom plugin's `build-zoom-meeting-sdk-app` skill lists eight of them as official. For the web there are `meetingsdk-web-sample` and `meetingsdk-web`, the latter labeled Web NPM. Framework samples exist for React (`meetingsdk-react-sample`), Angular (`meetingsdk-angular-sample`) and Vue.js (`meetingsdk-vuejs-sample`). The auth sample is `meetingsdk-auth-endpoint-sample`. On Linux, `meetingsdk-headless-linux-sample` is the headless sample and `meetingsdk-linux-raw-recording-sample` is the raw data one. A React developer, for example, would find the matching repository at https://github.com/zoom/meetingsdk-react-sample.